**Q: I assumed I'd have to open Claude Cowork and kick off every Claude for Small Business workflow by hand each time. Is that how it works?**

That isn't required. The Claude for Small Business plugin, which runs in the Claude Cowork desktop app, can set each of its workflows to run on a schedule that you choose. The weekly brief is one example: if you set the /monday-brief workflow to "weekly" during setup, it runs at the same time every Monday. You can still start a workflow yourself, for instance by asking "give me my Monday brief" or running its slash command.